**The three parts of a Claude Cowork deck prompt**

A Claude Cowork prompt for building a deck from connected tools should do three things. It states the decision the deck has to support. It lays out the path Claude should follow, meaning where to start and what trail to follow outward. It also names the deliverables expected back. Claude Academy's example requests a PowerPoint deck of 12–15 slides with speaker notes, an Excel data appendix and a two-page Word brief, and ends with "Make an argument, not a summary."